`analysis.py` defines the contract for `run_analysis`, the merchant agent tool that is added when `enable_analysis` is set. The module is part of the `merchant_agent` package in Anthropic's anthropics/commerce-agents repository. The contract consists of the delegate's prompt and tools, `check_analysis_sql`, `cap_analysis_table`, and the metrics payload that is derived from an `AnalysisResult`.